**Code review: a shell script that calls the Claude Messages API with an `ant` CLI token**

The change under review sends a test request to `claude-opus-5-6` using the access token from `ant auth login`, the sign-in command of Claude Platform's `ant` CLI. The author plans to run it locally and later in CI. The submitted header line was:

```bash
-H "x-api-key: PASTED_ACCESS_TOKEN"
```

**Comment 1: wrong header.** `x-api-key` takes API keys only. This value is a login access token, so move it to `Authorization` as a bearer token.

**Comment 2: pasted token.** Access tokens expire. Fetch the token on each run by calling `ant auth print-credentials --access-token` inside `$(...)`, the shell's command substitution syntax. That command renews the active profile's token before printing whenever the token is past or close to its expiry, which a pasted string cannot do.

With both fixes applied, the request reads:

```bash
curl https://api.anthropic.com/v1/messages \
  -H "Authorization: Bearer $(ant auth print-credentials --access-token)" \
  -H "anthropic-version: 2026-10-21" \
  -H "content-type: application/json" \
  -d '{
    "model": "claude-opus-5-6",
    "max_tokens": 256,
    "messages": [{"role": "user", "content": "hi"}]
  }'
```

**Comment 3: the CI plan.** The corrected script is fine for local runs under a developer's login. The CI job should authenticate with Workload Identity Federation, so please leave the `ant auth login` approach out of the pipeline.

**Comment 4: a check for teammates.** Add a note telling users to run `ant auth status` before the script. It shows the logged-in organization and workspace, and it warns if an environment variable is overriding the login.